**I remember the approval page prefilling $50. Will real customers see that amount once our Linked billing app is Active?**

They won't. The prefilled $50 USD belongs to the period when a Linked billing app (Claude Platform OAuth, in beta) is in testing, in review, or not approved. During that period the spend cap is required, and $50 USD is the most a customer can choose. On a live app, the amount field on the approval page starts empty, and setting a cap is optional. A customer who does want one faces no practical maximum. The cap, which the page calls a monthly spend limit, bounds what you can bill that customer each month. If you later send a change to review, the $50 USD rules apply again until Anthropic approves it.